Diego, a Console Admin at a small analytics company, tried making developers sign in to Claude Console every three days. After a month he decided to drop the rule. Two days later a developer was sent to the sign-in screen anyway and asked whether the change had saved.

It had. To turn off session duration controls, an admin selects "Disable" next to Shortened session length, the setting that caps how long sessions last. Disabling does not extend sessions that already exist: they continue to expire at their scheduled time. New sessions return to the default behavior and remain active as long as the user stays active.

The developer's session began under the 3-day limit, so it ended on schedule. After she signs in, her new session follows the default. Disabling works this way in Enterprise organizations too.